Prompt cache reads on Claude Platform are priced as a share of each model's base input price, and the share differs by model. The general rate is 10%, which applies to Claude Sonnet 5, for instance. Claude Fable 5.2, Claude Mythos 5.2, Claude Fable 5.1 and Claude Mythos 5.1 charge 2.5%. Claude Opus 5.6, Claude Opus 5.5, Claude Sonnet 5.6 and Claude Sonnet 5.5 charge 5%.